An older real-estate listing assistant is still pinned to `claude-sonnet-4-6`. Agents keep one chat open per property for months, and the maintainer wonders whether automatic summarizing of old history requires moving to a newer model first.

It does not. Threshold compaction, the beta Messages API feature (header `compact-2026-01-12`, edit type `compact_20260112`) that summarizes older context at a token threshold, supports `claude-sonnet-4-6`. The supported models are:

- Sonnet: `claude-sonnet-5-6`, `claude-sonnet-5-5`, `claude-sonnet-5`, `claude-sonnet-4-6`
- Opus: `claude-opus-5-6`, `claude-opus-5-5`, `claude-opus-5`, `claude-opus-4-8`, `claude-opus-4-7`, `claude-opus-4-6`
- Haiku: `claude-haiku-5-5`, `claude-haiku-4-5-20251001`
- Fable: `claude-fable-5-2`, `claude-fable-5-1`, `claude-fable-5`
- Mythos: `claude-mythos-5-2`, `claude-mythos-5-1`, `claude-mythos-5`, `claude-mythos-preview`

The maintainer can keep the current model and add the edit to `context_management.edits`. If the assistant later moves to `claude-opus-5-6`, `max_tokens` should be at least 16,000, because Claude Opus 5.6 writes long summaries.